Five tools are available for working with Addgene's catalog from Claude. Two have names that refer to plasmids, `get_plasmid` and `list_plasmids`, and two have names that refer to viral preps, `get_viral_prep` and `list_viral_preps`. The remaining one is `get_genbank_url`. Together they make up the tool list of the Addgene plugin, as shown in the Claude marketplace.